**Q: I'm guessing the claude-for-legal integration tracker doesn't treat HR's and IT's tasks as legal's own work. Does it keep them apart?**

It does. The integration-management skill in the corporate-legal plugin of Anthropic's claude-for-legal repository splits its workplan into legal-owns items and legal-supports items, which another function owns. On Day 1, HR owns employee announcements and communications, which legal reviews, and benefits coverage confirmation, where legal advises on COBRA and plan terms; the business owns customer letters, which legal checks for accuracy. On Day 30, IT owns the data migration privacy review, and facilities owns the real estate lease review for assignment provisions, with legal advising on both. On Day 90, HR owns full harmonization documentation while legal advises on employment law.